**Why a pre-created memory directory fails a Managed Agents work item**

An empty folder made by hand at `/mnt/memory/user-preferences` is enough to make a self-hosted Claude Managed Agents worker fail the work item for a session whose store mounts there. In this Claude API beta, the worker owns each store directory's lifecycle: it makes the directory upon claiming the session and deletes it once done. You prepare only the parent, `/mnt/memory`. The per-store directory is the store's `mount_path`, written `mountPath` in Java and PHP and `MountPath` in C# and Go.